**Host style variables in an MCP App for Claude**

Host style variables are CSS custom properties that Claude supplies to an MCP App, the widget it renders in a sandboxed iframe. When the app uses them for text and borders and also leaves its background transparent, it looks like part of the conversation rather than an embedded box. The same combination makes the app follow the user's light or dark mode automatically.